An estimated cost of `"43157.180000"` in a response to a Claude for Government tenant usage key (beta) means about $431.57, because the figure is in US cents. It also leaves out any usage on Anthropic-managed tiers. That figure is the `amount` field, which the Analytics API's cost response places beside `currency`, `list_amount`, and `requests` inside the `cost` object of every `data` row:

```json
"cost": {
  "currency": "USD",
  "amount": "43157.180000",
  "list_amount": "43157.180000",
  "requests": 4698
}
```